**Finding out who is in a Client View meeting**

An app that embeds a full-page Zoom meeting through the Zoom Meeting SDK for Web's Client View has two calls for learning about participants. For everyone in the meeting, it calls `ZoomMtg.getAttendeeslist({})`. For the current user alone, it passes a `success` callback and reads `res.result.currentUser` from the response of `ZoomMtg.getCurrentUser`. Both appear among the `ZoomMtg` methods in zoom-meeting-sdk-web, a skill in the partner-built Zoom plugin within Anthropic's knowledge-work-plugins repository.

```javascript
// All attendees
ZoomMtg.getAttendeeslist({});

// Current user, via callback
ZoomMtg.getCurrentUser({ success: (res) => console.log(res.result.currentUser) });
```